**How to request a matter briefing in the litigation-legal plugin**

These steps apply to the `matter-briefing` skill in the `litigation-legal` plugin of Anthropic's claude-for-legal repository.

**1. Ask for the briefing.** The command takes a slug, the identifier of the matter:

```
/matter-briefing [slug]
```

The skill is also meant for plain requests such as "brief me on [matter]" or "where are we on [matter]". A slug is required. When it is missing or ambiguous, the skill tells Claude to have you pick from a list of active matters.

**2. Pass the conflicts gate.** Before any briefing is written, Claude is instructed to look for the slug in `_log.yaml`. The skill calls this gate unbypassable. If the matter is absent, Claude is to refuse and send you to `/litigation-legal:matter-intake`, which runs the conflicts check and sets up the matter workspace.

**3. Know what gets read.** Under `~/.claude/plugins/config/claude-for-legal/litigation-legal/`, the skill loads the structured row from `matters/_log.yaml`, the narrative intake from `matters/[slug]/matter.md`, the event log from `matters/[slug]/history.md`, and `CLAUDE.md`. That last file provides relevant stakeholders and the risk calibration that gives "risk: high" a specific meaning.

**4. Read the top of the briefing first.** It begins with a work-product header, which differs by role according to the plugin config. Six fields follow: status, risk rating (severity × likelihood), materiality, outside counsel, last-updated date and conflicts status. Being in the log does not mean that conflicts have cleared, so check the last field. The template flags it when the status is `pending` or `not-run`.